A chemistry quiz tutor holds the answer key in its system prompt, along with a rule against revealing it. Its backend already condenses long sessions, and the product team suggests reusing that text as a "your session so far" panel for students.

That panel is a bad idea. The condensed text comes from on-demand compaction, the beta Claude API feature (header `compact-2026-09-04`) that returns a readable summary in a `compaction` block. A summary can still include confidential values, so it shouldn't be shown to end users.

On Claude Opus 5.6 and Claude Sonnet 5.6, the default summarization prompt does tell Claude to leave out values that the system prompt or system messages say not to reveal, to keep the rule protecting each value, and to feel free to include what the user shared. Because a custom `instructions` string replaces the default prompt, a team that writes one should repeat those same directions in it.